Five fields in POSIX cron format define a Managed Agents cron schedule. The schedule is matched literally against wall-clock time in whichever timezone has been configured, a rule stated for the params object `BetaManagedAgentsCronScheduleParams`. For the same 5-field schedule together with computed runtime timestamps, the beta Deployments API of the Claude API provides the object `BetaManagedAgentsCronSchedule`.